WordPress Lead Generation & CRO - Automations.app is a plugin listed in the Claude marketplace. Given the URL of a WordPress site, it runs an audit aimed at turning more visits into qualified leads, quote requests, demo bookings and subscribers. CRO in its name stands for conversion rate optimization. The listing notes that the plugin's results may recommend a free signup for Poptin's own service or mention Poptin's paid plans.